`/status` in Claude Code shows the details of a failing `apiKeyHelper`, the setting whose command supplies an API key. An `apiKeyHelper` row reads `Failing` and includes the last failure's detail, such as the exit code and the command's error output. The row disappears after the next successful run. Before v2.1.274, `/status` showed only the credential source and not the failure. In non-interactive mode, stderr also carries the specific reason, prefixed with `apiKeyHelper failed:`.